**Three bug tickets from a Python Security posture viewer**

An internal Python app displays results from the Compliance API's Security posture endpoint, which returns an entry per evaluated security control. These tickets were closed in one sprint.

**Ticket 1: runs appear out of order.** The app sorted on the raw `evaluated_at` string. Times carry six fractional digits or none, so `2027-02-09T09:00:02.417305Z` sorted ahead of the earlier `2027-02-09T09:00:02Z`. The fix parses before comparing:

```python
from datetime import datetime

runs.sort(key=lambda r: datetime.fromisoformat(
    r["evaluated_at"].replace("Z", "+00:00")))
```

**Ticket 2: a fixed section table would raise `KeyError`.** Controls were filed into a dictionary built from the 10 current `section` values: `identity_access`, `data_privacy`, `capabilities`, `connectors_integrations`, `chats_desktop_mdm`, `cowork_admin_console`, `cowork_desktop_mdm`, `claude_code_admin_console`, `claude_code_managed_settings`, and `healthy_adoption`. That list can grow. A value outside it now gets a group of its own:

```python
groups = {}
for control in response["controls"]:
    groups.setdefault(control["section"], []).append(control)
```

**Ticket 3: the email domains row shows as a failure, with "None" beside it.** The template marked any `rating` other than `passed` as failed. Anthropic's example response shows why that is too coarse. There, `allowed_invite_domains` has status and rating `descriptive` and a `desired_state` of `null`. In the same response, `oauth_conditional_access` has status and rating `not_attested`, with `null` in `setting_name` and `current_value`. The template now prints the rating it receives and leaves the cell blank when a value is `null`.